Pasting a school's entire room-booking table into a chat message has become unwieldy for the developer of a timetable tool. The agent, running on Claude Managed Agents, should instead find the table as an ordinary file at a known path.

Mounting the file into the session gives it that. In the TypeScript SDK, upload the file first, then list it under `resources` when creating the session:

```ts
const uploaded = await client.beta.files.upload({ file })
const session = await client.beta.sessions.create({
  /* ... */
  resources: [{ type: 'file', file_id: uploaded.id, mount_path: '/data.csv' }],
})
```

The resource entry has `type: 'file'`, the uploaded file's ID as `file_id`, and a `mount_path` that says where the file is mounted. That path must be absolute: `/data.csv` qualifies, while `data.csv` does not. Session creation makes a session-scoped copy of the file, so the mounted resource carries a different `file_id` than the upload.